# Decision guide: is this GitHub behavior in Claude something you can fix?

Several situations with Claude's GitHub integration look like faults. Match yours to an entry below before changing settings.

**Organization settings > Git providers says you must be a GitHub organization owner, though you are one.** Check whether your Claude organization has zero data retention (ZDR) enabled for Claude Code. If so, this message may appear at claude.ai/admin-settings/source-control regardless of your owner status. Editing GitHub roles or app permissions won't clear it, and neither will a disconnect followed by a reconnect. Your Anthropic account team is the contact if you need linking.

**Claude Code analytics offers no contribution metrics.** For a ZDR organization this is expected. ZDR doesn't let Anthropic store the organization's GitHub connection, which blocks these metrics just as it blocks linking the Claude GitHub App.

**A repository preview has disappeared from a project.** Check whether you still have access to that repository on GitHub. Losing access removes the preview and your ability to view the contents in projects where the repository was added. Your conversation history stays in place.

**You want a second or third repository in the same chat or project.** No workaround is needed, because adding several repositories is supported and gives Claude more complete context. The condition is size: together they must fit within Claude's context window, the amount of text that Claude can work with at once. In a project, "Configure files" lets you trim the selection to key files and directories.